**My company rolled out new settings to our laptops, and now Claude Code insists on a "gateway" login. What triggers that, and is there any exception?**

That requirement comes from the managed settings your administrator put on the machine. Either of two settings triggers it: `forceLoginMethod` set to `"gateway"`, or a value for `forceLoginGatewayUrl`. With either in place, a Claude Code session on that machine needs the Claude apps gateway sign-in, which Claude Code's messages call the "Cloud gateway".

The exception is a session that uses a cloud provider. If you select one through a variable such as `CLAUDE_CODE_USE_BEDROCK`, the session doesn't need the gateway sign-in. Otherwise, run `/login` and sign in on the **Cloud gateway** screen.